**Our Console API key returns 403 inside sessions that go through our self-hosted Agent Proxy. It's our own company's key, so why is it rejected?**

The proxy treats it as a key from a different organization. Sessions run in your claude.ai organization, and your Claude Console organization is a separate one, so a Console API key counts as another organization's key even though your company owns both. When a program inside a session calls the Claude API with any key from another organization, the call can fail with a 403. To permit it, add the Console organization's ID to the `SELF_HOSTED_AGENT_PROXY_EXTRA_ALLOWED_ORG_IDS` environment variable on every copy of the proxy and restart the proxy. List only organizations you control, and expect that some calls can still fail afterward.